A site reliability engineer has already taught his agent pipeline to notice when it is stuck. He still sees runs with no spending bound and half-finished work lost when an agent runs out of turns, and he wonders what to add next. Twilio's Michael Carpenter described the order he followed in the Feature Factory, his self-learning development system built with Claude Code. Stall detection, which flags repeated tool calls, oscillation and idleness, came first. Safety floors then replaced the infinite budget defaults. Sandbox mode followed, to provide isolation. After that came phase retry, which preserved partial progress when an agent hit its turn limit. Carpenter presented these as earned steps toward running with no human in the loop. Two of them match the engineer's problems directly: safety floors for the unbounded budgets and phase retry for the lost work.